**Planning a nightly job that checks 30 marketplace branches. If I split the calls between the repo and zip validators, do I get double the throughput?**

Splitting gains nothing. In the Claude Enterprise Plugins API, `validate_repository` and `validate_archive` share one limit of 10 validations a minute per organization, and every validation also counts as a read. Pace the 30 checks so that no minute holds more than 10.

Budget for slow calls too. One validation can run for up to 120 seconds, so set your client's timeout well over 120 seconds. A validation that doesn't finish in that time says so in its report, with `manifest_error_code: "marketplace_validate_deadline_exceeded"`, so have the job look for that code.